**A proxy answers 401 after a Claude Code update**

If a proxy returns 401 to Claude Code, and the setup pairs a custom `ANTHROPIC_BASE_URL` with `ANTHROPIC_AUTH_TOKEN`, a missing header may be the cause. Version 2.1.353, dated December 18, 2026, limited what fills in `x-api-key` on such requests. Three things still set it: the `ANTHROPIC_API_KEY` variable, `apiKeyHelper`, and a custom header. Configuring any one of them is the fix that the release recommended for the 401 response.